New agents at an insurance call center start in cohorts, and a developer is writing the onboarding job for Claude Enterprise. Each invitation should set the person's role to `managed` and place them in their shift's group. Her permission request lists one item, the one that mentions invites.

That item, `write:members`, lets an Enterprise Admin API key create invites and change member roles, but it falls short for this job. Three actions require `write:members` and `write:rbac_groups` on the same key:

- assigning the `managed` role while changing an existing member's role
- assigning the `managed` role on an invite
- assigning groups on an invite

Her job uses the last two, so she asks the primary owner to select both scopes. If the job also lists groups first, it needs `read:rbac_groups`, because these write scopes don't cover read endpoints.